**High-signal tool responses for Claude**

A high-signal tool response contains only what Claude needs in order to reason about its next step. When designing tools for the Claude API, return semantic, stable identifiers such as slugs or UUIDs in place of opaque internal references, and leave out the remaining fields. Bloated responses waste context, and they make it harder for Claude to pick out what matters.